A `tool_result` block carries a tool's output back to Claude in the Messages API. It has three fields in the Claude Cookbook's traditional tool calling loop: `type`, set to `"tool_result"`; `tool_use_id`, which holds the `id` of the matching tool use block; and `content`, which holds the output. The Python code converts the function's return value with `str()` before placing it in the block.

```python
content = str(result)
tool_result = {
    "type": "tool_result",
    "tool_use_id": tool_use_id,
    "content": content,
}
```